**Compatibility rule for Stable MCP extensions**

The Stable compatibility rule in SEP-3392 (created 2026-09-25) confines breaking changes in a Stable Model Context Protocol extension to a new revision keyed to a core protocol revision. For a pair of peers, the extension behaves as defined for the protocol revision they negotiate. A revision MUST NOT change behavior already defined for an earlier protocol revision. No new identifier is needed for such a change; one is used only when the old and new behavior must coexist under one protocol revision.